**Q: Does context window size matter for RAG, or is it all about the retriever?**

It matters. Retrieval augmented generation (RAG) means fetching relevant material, such as internal knowledge-base or support documents, and giving it to the model so it can answer domain-specific questions. How much of that material the model can take in depends on its context window.

The evaluation in the July 2, 2024 Claude Cookbook guide "Retrieval augmented generation" states the relationship this way: a larger context window lets the model incorporate more retrieved information, and that improves the quality of the output it generates. Window size thus affects how well the model can make use of what retrieval finds.